Fifteen percent is the fallback limit for flagging a gap between two estimates of an operation's machine hours, and it must be printed with the exact words "default threshold, not plant-set". A threshold in the Plant context takes its place where the plant has one. The gap is calculated in code, a flagged variance names what drives it, and all hours, ranges and variances end up in the figures block. Anthropic's Claude for Manufacturing plugin gives Claude this rule in quote-build, for operations where two rungs of the hours ladder both yield a figure.